**When the "Workflow validation failed" error tends to appear**

*Q: My Claude Code job in GitHub Actions stops with "Workflow validation failed". Is there a usual culprit?*

There is a usual setting for it. With Claude Code in GitHub Actions, the "Workflow validation failed" error typically occurs with reusable workflows, so start by seeing whether your setup uses one. "Typically" doesn't mean always, but it is the common case. From there, confirm that the workflow syntax is correct and that every required parameter is being passed. Should the error remain after those checks, you can file an issue that includes your workflow configuration at github.com/anthropics/claude-code-action.